**Reading and editing a video's metadata in Zoom Events**

A video ID is all the path needs when an integration reads or edits one video's metadata in the Zoom Events API, since no event or hub appears in it. Relative to the base URL `https://api.zoom.us/v2`, the path is:

```
/zoom_events/videos/{videoId}/metadata
```

Sending PATCH updates the metadata, and sending GET returns it. In the Events reference that ships with the Zoom plugin in Anthropic's knowledge-work-plugins repository, these two operations are `updateVideoMetadata` and `getVideoMetadata`.